A podcast editing assistant sends Claude a note that a transcription job has started. While that request is still being processed, the transcription finishes. The developer plans to append the transcript as another `user` message directly after the first one.

That plan breaks a rule of async tools on the Claude API, where a slow custom tool call gets a running result first (`"status": "running"`) and late results afterward. Two results for the same call must have a response from Claude between them. A second `user` message doesn't provide the separation, since the API merges consecutive `user` messages.

The application should keep the transcript until the in-flight request returns. It then adds the transcript as a `tool_result` block, with the original call's `tool_use_id`, to the `user` message that follows Claude's response.